Three kinds of agent have prompts in the knowledge-wiki quickstart, a Claude Managed Agents example in `anthropics/claude-quickstarts`: the consolidation agents, the lead agent and the baseline analyst. A developer who wants to read those prompts will find them in the `prompts/` directory. The functions belonging to the quickstart's notebook are kept separately, in `utilities.py`.